**Questions and answers: beta status of Claude's web domain restrictions**

*Are domain lists for `web_search` and `web_fetch` a beta feature?*
That depends on the API. Claude Platform supports these lists, which control the sites that the two web tools can reach, in two places. The Messages API carries them with the status Available. Managed Agents carries them with the status Beta.

*Do I need to send a header?*
With Managed Agents, yes. Restricting web domains through that API requires the beta header `managed-agents-2026-04-01`. For the Messages API version of the feature, no required beta header is listed.

*What is a beta header for?*
It opens access to experimental features and new model capabilities ahead of the point when they join the standard API. `managed-agents-2026-04-01` is one such header, and the API that it is tied to is Managed Agents.

*Does the Beta label mean that only some models work?*
No. Where Managed Agents offers domain restrictions, they cover all models, just as the Messages API version does.

*On which platforms can I use the Managed Agents beta for this?*
Three platforms offer both routes: the Claude API, Claude Platform on AWS and Claude Models on Google Cloud (Anthropic managed). Each shows the same pair of statuses, Available for the Messages API and Beta for Managed Agents. Claude Models on Google Cloud (Google managed) and Microsoft Foundry list the feature for the Messages API only.

*My team on Claude Platform on AWS prefers to avoid beta features. Can we still limit the web tools?*
Yes. The Messages API has the feature as Available on that platform for every model, with no beta header listed for it.